**Retry policy: which Claude Tag API failures are worth resending?**

This policy sorts four error codes of the Claude Tag API, a beta for Claude Enterprise organizations, by what has to happen before another attempt.

**Resend if still needed: `slack_channel_set_up_settings_conflict` (`409`).** Some other change overlapped the Slack channel setup request. The request stored no setting, with the reply mode exception as the one caveat. Because the competing change might have removed or replaced the channel, don't build on the ID in the response. Send the setup request again when the channel is still required.

**Correct the input first: `slack_channel_set_up_settings_refused` (`400`).** The message has the form `settings.{setting}: {reason}`, as in "settings.model: must be a model the organization is offered". The new channel is set up but holds nothing. Once the value is right, change the channel's settings or resend the setup request.

**Check GitHub access first: `repository_not_available` (`400`).** Repository errors come from requests with an added entry, which is one absent from the same list in a current read. For this code, an added entry names nothing that Claude's GitHub App reaches in a GitHub organization connected in claude.ai. Go through `error.details.repositories`, which lists each such entry, and compare it with the claude.ai connection and with the App's installation.

**Don't resend: `bundle_on_call` (`400`).** A Bundle holds instructions, repositories, plugins, credentials, and domain entries, and this one belongs to the organization's on-call setup. The response says `bundle_id: the on-call bundle is edited in claude.ai`. Shrinking the request won't help, since the API refuses it even when it would change nothing. A person makes the edit in claude.ai.